Viewers keep leaving partway through the phone-format clips that Dana edits for a fitness app. She has figures showing how long people watch, but she is unsure what they mean or which new openings and closing prompts to try.

The Claude marketplace lists a plugin, TikTok Ads Optimizer - Automations.app, with a skill named `tiktok-ads-creative-retention`. According to the listing, it does three jobs: it reviews vertical TikTok ads, interprets video retention, and drafts testable hook, proof and CTA variants. A hook is the opening meant to catch attention, and a CTA is a call to action.

For Dana, the retention reading addresses her watch figures, and the drafted variants give her alternatives to test. The skill is one of 11 read-only agent skills in the plugin, available through "Add to Claude" on its marketplace page.